An automation tool at a property-maintenance firm has only a generic web-request step, with boxes for a URL, headers and a body. An engineer is moving its tenant-ticket summaries to the company's Google Cloud billing and must decide which old headers to keep.

The target is Claude Models on Google Cloud (Anthropic managed), the Anthropic-operated Claude API reached with Google credentials. With no SDK involved, the request authenticates by carrying a Google access token:

```
Authorization: Bearer <Google access token>
```

Two headers must be removed. `x-api-key` goes, as this platform has no API keys. `anthropic-workspace-id` goes too, because the workspace ID is already inside the URL. That URL differs from the Claude API's, and the engineer copies it from Anthropic's docs page for the platform. The request body and the `anthropic-version` and `anthropic-beta` headers are the Claude API's.